spArxx.io, a blockchain timestamping connector in the Claude marketplace, prices its agentic timestamps at 20 spArks, roughly $0.20. The price is quoted in spArks with the dollar figure given as an approximation. According to spArxx.io, this agentic rate is the lowest on its platform. The connector is built on MCP and lets an AI such as Claude register timestamps during a conversation.